Looping over every plugin in a Claude Enterprise organization and asking for its shares produces errors for some and empty results for others. The errors are `404` responses, which organization-owned plugins return. The empty lists come from member-owned plugins whose owners have not shared them, though a page with no entries settles the matter only if `next_page` is `null`. These are the rules of the Plugins API endpoint `GET /v1/organizations/plugins/{plugin_id}/shares`.